Revenue leaders who plan to bring Claude to a whole sales organization have setup decisions to make, a rollout to stage and a return on investment (ROI) to measure. Anthropic addresses these with a discussion of the setup choices, a three-phase rollout plan and an ROI measurement framework, all contained in its guide titled "Building an AI-native revenue organization."